**Our platform ships Claude Code preinstalled. To simplify onboarding, I'd like to patch out the Claude account sign-in and leave only API keys. Any problem with that?**

That isn't allowed unless Anthropic has mutually agreed to other terms with you. A company that offers Claude Code in its own product has to install and run it exactly as Anthropic publishes it, with the binary unmodified. Authentication is called out specifically: you may not remove, disable, or restrict any authentication method built into Claude Code. That covers signing in with a Claude account as well as signing in with the user's own API key, so hiding or blocking either one breaks the condition. Hosting Claude Code in your product also requires agreeing to Anthropic's Commercial Terms of Service.